Three agreements never show up in the answers that a network contracting specialist gets. All three are scans of signed paper, and a Word amendment isn't being read either. In the Contract Reasoning skill of Anthropic's Claude for Healthcare plugin, both cases call for liteparse (`@llamaindex/liteparse`), which is required for scanned PDFs and for any DOCX, XLSX or PPTX file. It is the skill's only extractor that can OCR. On a scanned page `pdftotext -layout` returns nothing (0 characters when measured), so without liteparse that contract is filed unreadable and drops out of every answer. She installs it in the plugin's documents server folder:

```
cd <plugin>/servers/documents && npm install
```

A corpus made up of text-layer PDFs works without it.